Starting over with a fresh workspace is sometimes the correct path to Enterprise Frontier Safeguards (EFS) for a customer whose workspace is already tied to their user profile, known as a linked workspace. One case is visible up front: migrate the customer's traffic to a newly created linked workspace whenever the old one is on Legacy zero data retention (Legacy ZDR). The other shows up during setup: go to the Claude Console and create a new linked workspace there if the Admin API request that attaches the bucket answers with `baa_confirmation_required`.